**Running code versus writing code: the idea behind the Claude.ai analysis tool**

When Anthropic announced the analysis tool for Claude.ai in October 2024, it drew a distinction between producing code and executing it. Claude could always write code, the company noted. The new element was that Claude could now run that code within Claude.ai to support analysis tasks.

Anthropic asked readers to think of the tool as a built-in code sandbox, meaning a place where Claude runs code while it works on a request. In that sandbox Claude could do complex math, analyze data and iterate on different ideas, and it could do all of this before sharing an answer.

The company compared the resulting process to the work of a real data analyst. Given data such as a CSV file, Claude no longer had to rely on abstract analysis alone. It could process the data systematically, cleaning, exploring and analyzing it step by step until, in Anthropic's description, it reached the correct result.

Two claims about quality accompanied this account, and both are Anthropic's own. The first was that the ability to process information and run code gave more accurate answers, building on what Anthropic called Claude 3.5 Sonnet's "state-of-the-art coding and data skills." The second was that answers produced with the tool were "not just well-reasoned, but are mathematically precise and reproducible."

In an update dated November 5, 2025, Anthropic said the tool was being replaced by code execution capabilities.